**Okay, I want to try AgentMail with Claude. I'm guessing I don't have to paste an API key in anywhere, but is that true, and does signing up cost anything?**

You guessed right: no API key is required in Claude. The AgentMail connector, which gives AI agents their own email inboxes, connects to Claude via OAuth, a sign-in authorization method, using your AgentMail console identity. AgentMail's listing in the Claude marketplace says the connection takes seconds. If you don't have a console identity yet, you can sign up at console.agentmail.to, and the listing states that sign-up is free. You then authorize the connector with that identity instead of supplying a key.